**Q: I came across something called Jentic in the Claude marketplace. What is it for?**

Jentic is a tool for searching APIs from inside Claude. An API is an interface that lets one program call another service. Jentic's page in the Claude marketplace, at claude.com/marketplace/plugins/jentic, says that it lets users search more than 10,000 APIs, and it carries the tagline "Search 10,000+ APIs and get the one you need." The search happens within Claude: a user describes the project in plain language, and Jentic returns the APIs that fit it. The marketplace page has an "Add to Claude" link for adding Jentic.